When token usage rises after tools are added to a Claude API integration, three pieces of content are worth checking. Names, descriptions and schemas of the tools are sent in the request, through the `tools` parameter. One type of content block consumes tokens in responses and in requests alike, and that is `tool_use`. Another type of content block adds tokens on the request side, and that is `tool_result`.